Taking a workspace off a service account in the Claude API calls for two IDs, the service account's and the workspace's, both placed in the request path. The caller must present an OAuth access token scoped to `org:admin`, because an Admin API key is not accepted here. The request is `DELETE /v1/organizations/service_accounts/{service_account_id}/workspaces/{workspace_id}`, and the endpoint's name is Remove Workspace From Service Account.